**Echoing `requestState` on retry**

`requestState` is an opaque server string that may appear in an MCP `InputRequiredResult` under the 2026-07-28 Multi Round-Trip Requests pattern. When it is present, the client MUST echo back its exact value on the retry of the original request. When it is absent, the client MUST NOT include one. After the response below, the retry carries the value `"AEAD-protected blob"` unchanged:

```json
{
  "jsonrpc": "2.0",
  "id": 1,
  "result": {
    "resultType": "input_required",
    "requestState": "AEAD-protected blob"
  }
}
```